A developer on a travel-booking agent using Claude Sonnet 5.6 logs only the first line of API errors and then diffs whole conversations by hand to find what broke a thinking block.

The full message from the Claude API can save some of that effort. When the history-editing check fails (the system prompt, tool list, or an earlier message changed since a thinking block was produced), the 400 begins ``messages.N.content.M: Invalid `signature` in `thinking` block. The block is bound to a different conversation.`` and suggests removing the block or setting `prefix_mismatch_behavior` to `"drop_block"`. Two more sentences can follow. One names the beta header, and appears when that header wasn't sent; the `block_binding` setting needs the beta `thinking-binding-controls-2026-08-01`. The other, which is optional, names the first message that changed. The developer should log the complete text and not rely on the second sentence being present.